**Am I right that an agent has to identify itself before pulling anything from EDGAR with `edgartools`?**

Yes. The `edgartools-sec-data` skill in Anthropic's Research Desk workshop explains that the SEC requires a contact identity on automated requests, so it tells the agent to set one before any other call, in every session. There are two equivalent ways. One is in Python:

```python
from edgar import set_identity
set_identity("Research Desk workshop attendee@example.com")  # use the EDGAR_IDENTITY value you were given
```

The other is to export the `EDGAR_IDENTITY` environment variable before Python is started. The instruction applies per session, so a new session sets the identity again before it looks up a company or a filing.